# Design note: allowing or requiring tags on Claude chats and sessions

**Context.** In an eligible Claude Enterprise organization, a tag is a spend category such as `cost_code`, and a value is the code assigned under it. Work outside a project can be tagged on the chat or session, but each tag has this turned off by default. An Owner changes it in the tag's Tag settings, under Chats and sessions.

**Option 1: Optional.** Users may put the tag on chats and sessions, and nothing forces them to. Claude Code usage with no project or tag set goes untagged, and Claude Code gives no warning unless the organization requires a tag. Admins who choose this option should tell their users.

**Option 2: Required.** Users must set a value on new chats and sessions. The tag has to be set to "Predefined values only," which means users choose from the Owner's list.

**Free-text values.** A tag whose Allowed values setting is "Any value" lets a user type a value on web and desktop. Admins in the organization can see what was typed. The value stays even if the user removes the tag or the chat is deleted, so users should keep sensitive information out of it.

**Choosing.** An organization with a fixed list of codes that wants a value on new chats and sessions picks "Predefined values only" with "Required." One that needs users to enter codes themselves picks "Any value" with "Optional," and warns its users that typed values persist and that untagged Claude Code work raises no alert.